**Reference: The MAIA Connector's Tools**

The Claude marketplace on claude.com lists MAIA as a geospatial research engine. It takes questions in any field about places in the United States and builds answers from the physical world as map and table datasets. The MAIA connector for Claude offers 20 tools, shown here in alphabetical order:

```
add_county_of_choice
approve_step
create_project
find_county
get_import
get_project
get_run
get_upload_link
import_rows
list_projects
list_skills
maia_guide
project_schema
query_project
respond
save_skill
save_to_maia_memory
search_docs
send_message
stop_run
```

**What the connector lets a user do**

MAIA builds each answer as a project with a map and a table, and the connector covers several parts of that work. A user can start a project for a county and send follow-up requests. While a run is under way, the user can answer the questions that MAIA asks and approve larger steps. Checking progress is supported, and so is reviewing the layers and views of the user's projects.

**What persists between projects**

Notes and reusable skills can be saved through the connector, and MAIA draws on them in later projects. Three of the 20 tool names refer to memory or skills: `save_to_maia_memory`, `save_skill` and `list_skills`.